**Am I right that system classification activities and custom activity labels count as the same thing for Tres Finance rules?**

That matches what the tres-erp-rule-suggestions skill says. Classification activities are the system-assigned values on a transaction, such as `INTERNAL TRANSFER` or `STAKING REWARDS`, and custom activity labels are the second source of tags. According to this TRES Finance plugin skill, the two are interchangeable in the rule engine, a point it sums up as "Tags are activities". For that reason it tells Claude to always merge both sources into one list called "TAGS" and never to show them to the user as separate categories.